**`ALL_PROXY` and plugin downloads in Claude Code**

`ALL_PROXY` is a proxy variable that affects how Claude Code fetches plugin marketplaces and plugins. Claude Code 2.1.325 (November 13, 2026) changed those downloads to go through a CONNECT tunnel when `ALL_PROXY` is the only proxy that is set. If that proxy refuses CONNECT, the marketplace and plugin downloads now fail.